A team building a technical-book drafting tool keeps hitting the length limit mid-sentence and is choosing a model that can carry on from that point. Resumable Messages do this, and they are in beta on select models. On the Claude API, Claude Opus 4.8 and Claude 5 and later models support them. A cloud platform might support fewer models, so a team deploying there should check that platform's list. This Python SDK request enables the feature on Claude Opus 5.6:

```python
client = anthropic.Anthropic()

with client.beta.messages.stream(
    model="claude-opus-5-6",
    max_tokens=32768,
    messages=[{"role": "user", "content": "Write a 20,000-word guide to SQL indexes."}],
    resumption={"type": "enabled"},
    betas=["resumption-2026-10-08"],
) as stream:
    response = stream.get_final_message()
```

If the turn pauses, the token for continuing arrives in `response.stop_details`.